Staff experiments and client requests share one Anthropic organization at a patent-search startup, and nothing on a request identifies the client. The lead developer wants to know what must exist before clients can be offered no-retention handling.

Offering end customers zero data retention (ZDR) has three prerequisites:

- **An organization for end-customer traffic.** The startup's own usage might need a separate organization, and "Separate eligible traffic" explains how to tell.
- **User profile IDs on requests.** Requests for the end customers being offered ZDR carry a user profile ID. The team creates user profiles, attributes requests to them, and then checks its traffic. On a cloud platform, it checks what to link first.
- **An admin who can accept the terms.** The team finds out who qualifies and how to open the Verification Portal.

The startup can get the terms before the first two items are finished, so that work can run alongside the engineering.